Real-time cryptocurrency prices and a view of the market as a whole are both available to Claude through one marketplace plugin. The market-wide data includes the Fear and Greed Index, which is counted among the global market metrics, along with BTC/ETH (bitcoin and ether) dominance data. The Claude marketplace listing that offers the quotes, the metrics and the dominance figures is CoinMarketCap, which calls its toolset CoinMarketCap MCP.